Proxy logs at a regional bank's IT department show every analyst's laptop calling an Anthropic address about six times an hour. The network engineer is puzzled, because the analysts' prompts are supposed to go to the company's own inference provider.

The traffic comes from Claude Desktop managed through the Enterprise Admin Console, where administrators save a configuration that Anthropic delivers to users' apps. The app contacts `api.anthropic.com` at every launch to check the user's sign-in and download that configuration. While running, it contacts `api.anthropic.com` again every 10 minutes by default to look for configuration changes, which explains the rhythm in the logs. Separately, the app contacts `claude.ai` when the user signs in, and the sign-in pages load scripts and browser checks from other required hosts. Prompts, responses, and files still go to the inference provider.